`session.id` does double duty once `client.beta.sessions.create` has returned in the TypeScript SDK: it identifies the Claude Managed Agents session, alongside `session.status`, and it completes the address of the session's trace.

```typescript
console.log(session.id, session.status);
console.log(`Trace: https://platform.claude.com/workspaces/default/agents/sessions/${session.id}`);
```

The word `default` in that URL fits an API key in the Default workspace. For a key from another workspace, that workspace's ID replaces it.